**Q: How long after attaching my own key to a workspace does it kick in? I was expecting instant.**

It depends on whether the workspace has handled requests yet. On Claude Platform and Claude Platform on AWS, a customer-managed encryption key (CMEK) attached before a workspace's first request takes effect with that request. In a workspace that's already in use, the key can take up to a day to take effect, and data written during that wait stays under Anthropic's key.

Since your key protects only data written after it takes effect, that gap is why Anthropic recommends a new workspace. Create the workspace, attach the key, and only then send the first request.